`/portfolio-status` is the command that the litigation-legal plugin's `cold-start-interview` skill (GitHub repository anthropics/claude-for-legal) suggests as the user's first one after setup. The skill gives two reasons in its scripted suggestion: "it shows you at a glance where the portfolio sits, and it's zero-input to try." The same suggestion lets the user describe what is on their plate instead, so that Claude picks a command.